Content that is private to each person does not appear when a Claude Data dashboard or a Claude Motion film is downloaded as a ZIP archive through the Compliance API. Other organizations' saved results are absent too, along with any collection that the app doesn't export. These omissions describe the Artifact's content file, `files/_data.jsonl`, which `GET /v1/compliance/apps/code/artifacts/{artifact_id}/content` includes in the archive for `claude_dashboards` and `claude_motion` Artifacts.